Helping people interact with AI effectively and responsibly, beyond just "cool prompts," is the vision that Anthropic recognized as shared with the creators of the AI Fluency Framework. A newcomer to AI and a practiced user are both in the intended audience, because the aim is for AI Fluency to be useful and accessible whatever a person's level of AI expertise. The Claude Academy course built with that aim is "AI Fluency: Framework and foundations."